After connecting or disconnecting an MCP, a user of the IP Counsel (ip-legal) plugin from Anthropic's claude-for-legal repository can have the plugin notice the change without repeating the full setup. A narrower run tests whether Slack, document storage, legal research, patent research and the IP management system are available, then refreshes `## Available integrations` in the practice profile. It does not re-interview the lawyer. The command is:

```
/ip-legal:cold-start-interview --check-integrations
```